**Decision guide: choosing the shape of a K–2 literacy lesson**

The `k12-lesson-plan-creation` skill in Claude for Teachers gives Claude a series of branches for English language arts lessons. This guide follows them for the youngest students.

**Which grade band applies?** Grade band is the main structural branch. K–2 is foundational literacy; the others are transitional comprehension (3–5), literary and rhetorical analysis (6–8), and sophisticated analysis and argument (9–12).

**Which family is the target standard in?**
- RF (Foundational Skills) leads to Lesson Type A, Phonics/Decoding.
- RL or RI (Reading Literature or Informational) leads to Lesson Type B, Comprehension via Read-Aloud.

A brief phonics review warm-up is common to both types, and their primary focus is what separates them.

**For Type A, how much did the teacher ask for?**
- *One pattern*, such as "a lesson on magic-e": plan a focused 30–40 minutes on a single pattern, for instance a_e alone, and leave the others for later lessons.
- *A whole category*, such as "r-controlled vowels": cover its distinct sounds, which are ar, or, and er/ir/ur counted as one sound.
- *The complete literacy block*: plan 60–80 minutes. The typical order is oral-only Phonological Awareness, Phonics with explicit phoneme-grapheme mapping and real and nonsense words, Decodable Practice, Read-Aloud of complex text (nonfiction at least half the time), Vocabulary & Discussion of 2 Tier 2 words, Shared Writing of 1–2 co-constructed sentences, and an Exit Ticket with one word-reading and one word-spelling item. This block is used only on request.

**Does the cited standard fit the skill taught?** Oral hearing or blending with no print cites the phonological-awareness family (e.g. RF.2). Decoding or spelling cites phonics (RF.3). A lesson scoped as "oral identification only" never carries a decode-words standard.